A developer who wants to check which sentences and passages of a document an AI answer relied on needs references that point to those exact places. Anthropic's API feature for this purpose grounds Claude's answers in source documents and attaches detailed references to the text used, with the stated aim of more verifiable, trustworthy outputs. The feature is called Citations. Anthropic announced it on June 23, 2025, for Claude 3.5 Haiku and the new Claude 3.5 Sonnet.